The service app integration in Okta (type **API Services**, OIDC, machine-to-machine) holds the workload's own settings for Claude API Workload Identity Federation: the generated Client ID and the client authentication method. The remaining settings live elsewhere. Audience, scope, access policy and custom claims are all configured on the custom authorization server, and that server can be Okta's default one or a new one created for the purpose.